**Worked example: an order-status tool in C# that reports its own failures**

A support bot built with Anthropic's C# SDK needs to look up orders. The SDK's tool runner, a beta feature, runs the tools that Claude calls and sends the results back. Each tool is a `BetaRunnableTool`: a `Name`, a `Definition` that describes the tool to Claude, and a `Run` delegate that does the work. `FetchOrderStatus` is the application's own method.

```csharp
var client = new AnthropicClient();

var orderTool = new BetaRunnableTool
{
    Name = "get_order_status",
    Definition = new BetaTool
    {
        Name = "get_order_status",
        Description = "Look up the status of an order.",
        InputSchema = new InputSchema
        {
            Properties = new Dictionary<string, JsonElement>
            {
                ["order_id"] = JsonSerializer.SerializeToElement(new { type = "string" }),
            },
            Required = ["order_id"],
        },
    },
    Run = async (toolUse, cancellationToken) =>
    {
        try
        {
            return await FetchOrderStatus(
                toolUse.Input["order_id"].GetString()!,
                cancellationToken
            );
        }
        catch (HttpRequestException ex)
        {
            // Log the failure here.
            throw new BetaToolError($"Order service unavailable: {ex.Message}");
        }
    },
};

var runner = client.Beta.Messages.ToolRunner(
    new MessageCreateParams
    {
        Model = Model.ClaudeOpus5_6,
        MaxTokens = 1024,
        Messages = [new BetaUserMessageParam { Content = "Where is order A-1042?" }],
    },
    [orderTool]
);

Console.WriteLine(await runner.RunUntilDoneAsync());
```

The tool list is the second argument to `ToolRunner`, separate from `MessageCreateParams`, and `RunUntilDoneAsync()` drives the loop to its end.

When the order service is down, the `catch` block decides what Claude reads. The C# runner has no hook for inspecting a result before it is sent, so the delegate logs the failure and throws `BetaToolError`. The runner turns that into a `tool_result` with `is_error: true` and the supplied text.

Successful results can't be edited afterward either. The C# runner builds the `tool_result` block internally, so modifying it before it is appended, for example to add `cache_control`, is not currently supported.